A support-tooling team of twelve shares a single monthly Claude Code allowance. Their director, Ines, asks where the team's running total is kept and how far back it goes.

The shared allowance is a pooled budget on the Claude apps gateway, which gives a whole group one monthly budget. An ordinary group cap works differently, as a per-seat default that each member inherits. Pooled budgets require v2.1.316 or later on each gateway replica.

From gateway v2.1.316, the `pooled_spend` table records each group's monthly spend against its pooled budget, in cents, so a value of 120000 means $1,200. The table is retained for `admin.spend_retention_months`, which defaults to 13 and also governs the per-developer `spend` table. An hourly sweep enforces the window. The budget itself is stored in `spend_limits`.